**A colleague told me Claude's Jitter connector has nothing for uploading media or exporting, just file creation. True?**

That is mistaken. The Jitter connector's tool list in the Claude marketplace has two tools named for media uploads, `create_media_upload` and `complete_media_upload`, and one named for export, `get_export_url`. It also lists two for team libraries: `listTeamLibraryTokens` and `manageTeamLibrary`. File creation is covered by a different tool, `create_file`. The listing shows these as names without further detail. It also says that whatever Claude creates is a fully editable file in Jitter, the motion design platform, which you open there to refine, preview and export.